Giving people access to Claude for Government begins with connecting the agency's single sign-on. An agency may add directory provisioning, known as SCIM, though that step is optional. Both connections are the work of a tenant administrator, who manages the tenant at the top of the deployment, and both are made on the page called Identity and access.